**`results.jsonl` and crash safety**

`results.jsonl` protects finished work only if the eval runner appends to it as it goes. In `/claude-api hillclimb`, where a Claude-powered app is changed and re-evaluated each round, the file holds one JSON line per case per rep (repetition). The runner should add each line the moment that case completes. Written this way, the file already contains every completed result when a crash happens, so that work is not lost.